**Running a command past one hour from a subagent**

A job that needs more than an hour in the background was once capped when a subagent, rather than the main Claude Code session, had started it. The September 3, 2026 release, version 2.1.260, brought the two cases into line: the command continued until it either exited or was stopped. What the release dropped was the one-hour limit on subagent background commands.